According to its listing, the august connector can create a workspace for someone who does not have one yet. The user asks Claude to "set me up on august", gives the workspace a name and picks a vertical, and Claude creates it on the spot. The next step is for the user to connect their data, from which august builds digital twins, its models of the company's users.